The tunnel domain tells you which connectors have to go during the response to an MCP tunnel compromise in Claude Enterprise: any custom connector aimed at that domain is removed. This job falls to an Owner, not to the engineer who runs the tunnel stack, and there's nothing to do if those connectors are gone already. The place for it is https://claude.ai/admin-settings/connectors, the **Connectors** page in **Organization settings**.